**`--restricted`: file, settings, and session limits in Claude Code**

The `--restricted` flag (Claude Code v2.1.248 or later, meant for evaluation harnesses) limits more than the tool list. It applies these rules:

- Built-in file tools are confined to the working directories and some of Claude Code's own files.
- Only managed settings and settings passed with `--settings` are loaded.
- The `bypassPermissions` permission mode is refused.
- New cloud sessions are refused.

```bash
claude --restricted -p "query"
```